# Decision guide: one agent or a dynamic workflow for fact-checking?

Suppose legal will not approve an investor update until each of its 10 claims is traced to one of four source files. You can give the job to a single Claude Code agent, or ask for a dynamic workflow, where Claude writes a JavaScript script that coordinates many subagents, each starting with a clean context.

**What goes wrong with one agent.** Every document it reads stays in its context, and by around the seventh claim it starts to skim. Telling it to "double-check your findings" does not solve this, because that line is only an instruction, and instructions get dropped under context pressure.

**What the workflow changes.** Verification becomes part of the structure. The Claude Cookbook example uses fan-out plus adversarial verification in four stages:

1. One agent extracts the claims from the draft.
2. One verifier per claim runs in parallel and reads the source files fresh.
3. Skeptic agents challenge verdicts before they are accepted.
4. A final agent compiles a go/no-go report, which is the workflow's result.

**What you gain.** Small wording gaps get noticed. The draft called the company "the fastest-growing", while the article it quoted said "one of the fastest-growing online cycling retailers". A rushed single agent often misses that difference. The workflow's precision comes from a verifier with nothing else in context plus a skeptic, not from a smarter model.

**What you pay.** Many subagents use substantially more tokens. In the sample run published July 22, 2026, launched from the Python Agent SDK, the log showed about 50 agent tool calls and nearly 200,000 tokens from a 79-line script, and the job finished in 1.3 minutes for $0.60.

Choose a single agent when the task fits one context window and needs no independent verification.